"This model does not support assistant message prefill. The conversation must end with a user message." is the text of a Claude API 400 `invalid_request_error`. It means the request's last message was a prefilled assistant message and the target was a Claude 4.6 or later model or Claude Mythos Preview. Drop the prefill and use structured outputs on models that support it, `output_config.format`, or system prompt instructions.